`has_more` is the field that ends most pagination loops in the Claude Platform Compliance API: once it is `false`, the client stops requesting pages. The session endpoints are the exception, because they return no `has_more` at all. When listing local or remote sessions or reading session messages, the loop should end as soon as `next_page` is `null`. Until then, each `next_page` value is passed unchanged as the `page` token.